The practice profile of the `ai-governance-legal` plugin, in Anthropic's claude-for-legal repository, is the config that holds a team's AI governance settings. Its regulatory footprint section records the EU AI Act, state AI laws and sector regulators in scope. Its risk posture section is set to conservative, middle or aggressive. Its use case registry holds entries marked approved, conditional or never, along with the conditions attached to each entry.